**A Claude Code cloud session has no device. How can it send a message into a session that demands a trusted device, and is that logged?**

It is logged in the Compliance API feed, `GET /v1/compliance/activities`, as `ccr_cross_session_message_accepted`. The activity records that a message sent from one of a user's Claude Code cloud sessions was accepted by another session that belongs to the same user and requires a trusted device. You're right that a cloud session has no device. For that reason the server made a different check: it confirmed that the sending session also requires a trusted device. Note that both sessions in this activity belong to one user.